**Recipe card: daily Claude Code numbers from a Claude Console organization**

*Yields:* daily, per-user Claude Code metrics from the Claude Code Analytics API, namely sessions, lines of code, commits, pull requests, tool acceptance, and estimated cost by model.

*Price:* none. Claude Console organizations on the Claude API use this API for free.

*You need:*

- An organization that uses the Claude Platform and has access to the Admin API, of which the Claude Code Analytics API is a part.
- A Console Admin API key (`sk-ant-admin01-...`). An organization admin makes one on the Claude Console's Admin keys page, https://platform.claude.com/keys/admin-keys.
- A date for the `starting_at` query parameter.

*Method:* put the key in the environment variable `ANTHROPIC_ADMIN_KEY`, then request `/v1/organizations/usage_report/claude_code` with cURL, passing the key in the `x-api-key` header.

```bash
curl "https://api.anthropic.com/v1/organizations/usage_report/claude_code?starting_at=2025-09-08" \
  -H "anthropic-version: 2026-10-21" \
  -H "x-api-key: $ANTHROPIC_ADMIN_KEY"
```

*Variation for Claude Enterprise organizations:* Claude Code figures are also reported by Anthropic's other product analytics API, the Claude Enterprise Analytics API. Its user activity data holds per-user daily Claude Code sessions, commits, pull requests, lines of code, and tool actions.

*No substitutions:* the Console Admin API key from this recipe cannot call the Claude Enterprise Analytics API. That API takes an Analytics API key, which comes from claude.ai rather than the Claude Console.